**Wording a failure screen for linked billing**

"Linking didn't complete" is the accurate message for a refused approval in the Claude Platform OAuth linked billing beta. Follow it by asking which Claude account the person signed in with and what role they hold in the organization they want to link. Blaming a cancellation could be wrong: they may have been offered no organization, been blocked by **Who can link**, or been absent from a non-live app's test users. Each of these, like **Cancel**, returns `access_denied` described as `the user declined the request`.